**The 880-token cost of four extra browser members**

About 880 additional input tokens is the price of turning on all four optional members, beyond the 27 that Claude receives by default. That amount sits on top of the roughly 6,600 tokens the default set already adds to each request. A developer who wants a smaller count can disable members with `configs` instead. These figures belong to the Claude API's browser use tool, `browser_toolset_20260801`.